A mining company's analytics warehouse wipes and reloads its table of Claude Academy course records every night, even when only a handful of people studied that day.

The Admin API's enrollments list accepts a filter for incremental reads. Save the largest `updated_at` read so far, and pass it as `updated_at_gte` on the next run. In Python:

```python
import anthropic

client = anthropic.Anthropic()

last_updated_at = "2026-10-08T18:04:10.250000Z"

enrollments = client.organization.academy.enrollments.list(
    updated_at_gte=last_updated_at,
    order_by="updated_at",
    order="asc",
    limit=1000,
)
```

The warehouse has to allow for three limits. Results can include enrollments (one member's record in one course) that haven't changed. Enrollments that left the list aren't reported. An enrollment might be missed when its member rejoins the organization, or when an email address or course title changes.

The endpoint requires an Enterprise Admin API key with the `read:academy` scope, in a Claude Enterprise organization without HIPAA readiness enabled.